**Requests-per-minute limit in server-side fallback with fast mode**

Each model's requests-per-minute limit on the Claude API counts server-side fallback attempts, and one case counts double. When an attempt is refused at fast speed and then runs at standard speed, it counts as two requests against that model's requests-per-minute limit. Server-side fallback is the feature that hands a refused request to another model, and fast speed is what `speed: "fast"` asks for.